**Q: I want a before-and-after view for notebook changes that Claude makes through the TypeScript Agent SDK. Do I have to snapshot the file myself first?**

The result already contains both versions. The `NotebookEdit` tool returns a `NotebookEditOutput` with the original file contents in `original_file` and the updated contents in `updated_file`. It also includes `notebook_path`, `new_source`, `cell_type`, `language` and `edit_mode`.

Four fields are optional: `old_source`, `old_cell_type`, `cell_id` and `error`. The two cell-type fields accept different values, since `old_cell_type` can be `"raw"` while `cell_type` is only `"code"` or `"markdown"`.

```typescript
type NotebookEditOutput = {
  new_source: string;
  old_source?: string;
  old_cell_type?: "code" | "markdown" | "raw";
  cell_id?: string;
  cell_type: "code" | "markdown";
  language: string;
  edit_mode: string;
  error?: string;
  notebook_path: string;
  original_file: string;
  updated_file: string;
};
```